**Q: My Claude Code settings have a fallback list, and the first model in it has since been retired. Will a failover die on that entry?**

No. A fallback model chain is the ordered list that Claude Code turns to when your primary model is overloaded, unavailable, or returns another non-retryable server error. You set it with `--fallback-model` or the `fallbackModel` setting:

```json
{
  "fallbackModel": ["claude-sonnet-5", "claude-haiku-5-5"]
}
```

Once a request fails over, Claude Code works through the entries in order until one accepts it. If an entry can't be reached either, as with a retired model pinned in settings, the request moves to the next entry the same way. Chains are capped at three models after duplicates are removed, and the fallback lasts for the current turn only.